**`tool_type` or `toolset_name`: which one identifies a tool?**

*New here. Both appear under `tool_info` in our Inference hooks traffic and they look interchangeable.*

They describe different things. `tool_type` is the versioned type of a tool that Anthropic defines, `web_search_20250305` being one example. Every platform tool has it, and so do some client tools. Treat it as one whole string and test for equality; extracting a name or a date from it is the wrong approach.

`toolset_name` appears on some tools and labels the server or group a tool belongs to. An MCP server's `crm_search` tool might arrive with `"toolset_name": "crm"`. It isn't a stable identifier. Both fields reach a Claude Enterprise organization's AI security server in tool call frames.